Rosa runs a small bakery and has no website. She doesn't write code, has no eye for page layout, and would rather not draft the wording herself. While browsing the Claude marketplace, she finds a plugin aimed at that gap: B12 Website Generator, listed at claude.com/marketplace/plugins/b12-website-generator.

The plugin is powered by B12 and uses AI for the jobs Rosa wants to avoid. It generates the website, designs it, writes its code, and writes its copy, meaning the text that visitors read on the pages. According to B12's listing, the result is "a professional, engaging, and user-friendly website" created in seconds; that description of quality and speed is B12's own claim. Rosa can start from the listing's "Add to Claude" link, and the contact address given for the plugin is hello@b12.io.